**Fixed Income & Rates workflows in the LSEG plugin for Claude**

The LSEG plugin for Claude arranges its workflows under three headings. FX & Macro holds FX Carry Trade and Macro & Rates Dashboard, and Equities & Derivatives holds Equity Research and Option Volatility. The remaining heading, Fixed Income & Rates, contains four workflows, each built around a different object: one bond, a curve, a futures basis or a whole portfolio.

Bond Relative Value begins with a single bond. It prices the bond and splits its spread into three parts: G-spread (the spread over government yields), credit spread and a residual. A stress test across rate scenarios follows, and the aim is to determine whether the bond is rich or cheap.

Swap Curve Strategy constructs a full swap curve with government and inflation overlays. From that curve it computes metrics like the 2s10s slope (the gap between two-year and ten-year rates) and butterflies, and it gives trade recommendations that are DV01-neutral, DV01 being the change in value for a one-basis-point move in rates.

Bond Futures Basis identifies the cheapest-to-deliver, which is the bond least costly to deliver against a futures contract. It calculates gross and net basis, sets the implied repo rate against market repo, and assesses basis trade opportunities.

Portfolio Review moves up to the level of an entire bond portfolio. In one step it prices the holdings, aggregates risk metrics, projects cashflows and runs scenario analysis.